**The upgraded stack has no data in it**

If self-hosted Claude Managed Agents comes up on Docker Compose after an upgrade and its database is empty, review what was entered manually in `.env`. Two manual changes produce that result. One is supplying the `CMA_PG_USER` variable and nothing else, and the other is getting a volume name wrong. The way to avoid both is to have `keep-names.sh` record the database and volume names. Manual entries belong in the old release's `.env`, and only after an error from `keep-names.sh` requests them.